Some procedures survive only as tribal knowledge and need to be written out as exact commands, one step at a time. Others are already documented but lack troubleshooting and rollback steps, or lack an escalation path for when something fails. On-call and ops staff also have tasks they must be able to run repeatably. All four of these cases are listed as intended uses of `/runbook`, a skill in the Operations plugin in Anthropic's anthropics/knowledge-work-plugins repository.